# Sample handoff message to the administrator of an MCP server

A developer who uses workload authorization grants (WAG) in Claude Managed Agents often depends on someone else to configure the MCP server's side. WAG is a by-request beta on the Claude API that lets an agent call an OAuth-protected MCP server as itself. The message below shows what that administrator needs to know.

> Our agents declare `https://mcp.example.com/mcp`, and our `wag` credential uses that same `https` URL as its `mcp_server_url`. Could you first confirm that the server supports workload authorization grants? The server's documentation should say so, and if we run it ourselves, it has to be set up to accept them.
>
> Here is what your authorization server will see. When one of our sessions calls the MCP server, Anthropic signs a grant, which is a short-lived JWT identifying the agent and our organization. Anthropic submits the grant to your authorization server, gets an access token back, and calls the MCP server with that token.
>
> Please register this issuer, exactly and in full:
>
> `https://identity.anthropic.com/issuers/iss_abcdefghijklmnopqrstuv`
>
> It came back in the `auth` object when we created the credential. Don't expect it to load in a browser. It identifies our organization in every grant, and each `wag` credential we create shares it.
>
> Our agents also need access. If you want agent IDs, we will list every agent that calls the server in our multiagent session. Inline agents use the identity of the session's agent. If you accept a workspace ID, we will send the ID of the workspace where the sessions run, which covers all current and future agents in it.

The issuer above is an example value, and the place to register it depends on the MCP server. Once registration is complete, the developer references the vault at session creation, the same way as any other vault.